**Sorting events when two jobs share a session**

A recruiting platform written in Go has one agent screening résumés for two openings at once. Events from both background jobs land on one stream, and the developer has been guessing which is which from their timing.

In Claude Managed Agents (beta), each job is a workflow run, an execution of a program the agent wrote to run many agents. Every `workflow_run.*` event carries `workflow_run_id`, with a value like `wrun_…`, so events can be grouped by it. Go and C# name the field `WorkflowRunID`, Java uses `workflowRunId`, and PHP uses `workflowRunID`.

The ID is missing in exactly one case: a `workflow_run.error` event when no run was created. Go then shows `""`. The JSON value is `null`, Python and Rust give `None`, Ruby gives `nil`, and Java gives `Optional.empty()`.